Up to 85% of candidates use AI to complete take-home exercises, which leaves those tests revealing little about what an applicant can actually do. Other traditional screening tools have their own problems: a resume alone cannot settle interview eligibility, and screening calls made by hand absorb countless hours of recruiter time. Anthropic laid out these shortcomings in its case study of micro1, the recruiting company that conducts AI technical interviews with Claude.